**I've been poking around the Zoom plugin for Claude, and I got the impression that its iOS Video SDK skill only deals with camera and microphone. Is that right? I also need chat.**

No, its scope is wider than that. The iOS Video SDK skill in the Zoom plugin, found in Anthropic's knowledge-work-plugins repository, lists support for camera, mic, share and chat, along with advanced media flows that it marks as optional. Chat is therefore within what it covers. Session state is the other area it handles: managing that state with a tokenized join, meaning that the app enters the session using a token, and with event callbacks, through which the app hears about session events.